An actuarial team has moved to a new project, and a cleanup script at the pension fund tries to blank where its old Slack channel's Claude sessions run. It fails. Swapping in a different environment fails too, though yesterday's full write-back of unchanged settings went through.

The channel sits on a restricted pool, a self-hosted runner pool that only some members may use. In the Claude Tag API (beta, Claude Enterprise organizations only), changing or clearing `environment_id` on a channel or workspace that is on such a pool returns `400` with `runner_pool_restricted`. Reads work normally and return the pool's `ccpool_` ID. Resending that ID to the level that stores it makes no change to the environment, which explains yesterday's success.

The script should leave the ID as it is or omit it, and ask an organization owner to move the channel off the pool in claude.ai.